# Wispr Flow in the Claude Marketplace

Wispr Flow appears in the Claude marketplace at claude.com/marketplace/plugins/wispr-flow. It is an integration that links a person's Wispr Flow account to Claude, and its listing opens with the line "Your meetings, notes, and tasks from Wispr Flow — now native context for Claude."

Five kinds of captured material become available after the connection is made: recorded meetings, transcripts, scratchpad notes, calendar events and action items. The listing says Claude works with this material directly, and it sums up the practical difference in one phrase: "No copy-pasting, no switching tabs."

The method of access is ordinary language. According to the listing, once Wispr Flow is connected Claude can query the account in natural language and bring up the right meeting, transcript or note when the user needs it. The listing also makes two statements about how the data is handled. Everything stays tied to the user's account, and it is accessed only when the user asks.

Behind these requests is a set of tools, meaning named operations that the integration exposes to Claude. Wispr Flow lists 16 of them. Fifteen have names that concern meetings, calendar events, tasks or scratchpad notes. The remaining one, `get_account_info`, concerns account information.